Henrik is designing an internal form where team leads choose how Claude behaves in their Slack channel, and he needs to know which fields the form can offer.

The form can feed the Claude Tag API (beta, Claude Enterprise plan), whose channel requests accept a `settings` object with six fields:

- `enabled` is `true` or `false` and decides whether Claude is on.
- `instructions` holds guidance that Claude reads in every session, with a limit of 8,192 characters.
- `model` picks the model that new sessions start on.
- `environment_id` names the environment that sessions run in.
- `guest_policy` covers what Claude does while a Slack guest is present and in channels shared with another company.
- `reply_mode` governs when Claude replies.

Henrik caps his instructions box at 8,192 characters. He also notes on the form that some values aren't available in every channel or organization.